GitLab attaches three things to each agent action, according to its Claude Marketplace listing: an identity, a policy path and an audit record. The listing says these let platform and security teams see, attribute and control what agents do. It introduces the capability with the line "Watch every agent's action."